Vambe, the Chilean startup that automates sales conversations on WhatsApp and Instagram, implemented Claude quickly. According to the Claude Platform case study on the company, Claude was running in production within two weeks, and the whole path from Vambe's decision to full deployment took three weeks.